The `id` on the object returned by `$client->files->upload()` identifies a file stored with the Claude Files API. In the Anthropic PHP SDK (0.43.0 or later, no beta header), a message refers to that file through a `document` content block whose `source` has the type `file` and carries the ID under the key `fileID`.

```php
use Anthropic\Core\FileParam;

$file = $client->files->upload(
    file: FileParam::fromResource(fopen('upload_me.txt', 'r'), contentType: 'text/plain'),
);

$block = ['type' => 'document', 'source' => ['type' => 'file', 'fileID' => $file->id]];
```